`computer_toolset_20260801` is the toolset that provides computer use on Claude Sonnet 5.6, and it's the only supported route. Every earlier version of the computer use tool gets a 400 error from this model. For teams migrating from Claude Sonnet 5.5 or Claude Haiku 5.5, the impact falls on Amazon Bedrock code, because those two models accept `computer_20251124` on that platform.